**Q: Can I just put "resolution" as the outcome we want?**

Not in the demand-intake skill of the litigation-legal plugin, from Anthropic's claude-for-legal repository. Its desired-outcome question requires specific asks and rules out "resolution" as an answer. The examples it gives are payment of a set amount by a set date, cessation of a specific activity, cure within a stated number of days, or return of specific property. When a demand letter will contain more than one ask, the skill has the user put them in order, separating the primary ask from the fallback.